A vendor sells contract-summarizing software, and each customer chooses the cloud through which it reaches Claude. The product uses only the Messages API. The lead engineer wants one way to debug slow summaries and fears that some customers' clouds will need a custom logging layer.

OpenTelemetry tracing, which records requests as traces using a vendor-neutral standard, is available for the Messages API on all seven platforms:

- Claude API
- Claude Platform on AWS
- Claude Models on Google Cloud (Anthropic managed)
- Claude Models on Google Cloud (Google managed)
- Amazon Bedrock
- Amazon Bedrock (bedrock-runtime)
- Microsoft Foundry

All models are covered on each one. The engineer can therefore choose OpenTelemetry for every customer deployment and view the traces in an existing observability platform to debug failed or slow requests.